**EFS differences on AWS and Google Cloud after initial setup**

*Quick list, please: past the initial setup steps, what's different about offering EFS on the AWS and Google Cloud platforms?*

Four areas differ when you offer Enterprise Frontier Safeguards (EFS) on Claude Platform on AWS or Claude Models on Google Cloud (Anthropic managed). The first three run through your Anthropic account team:

1. **EFS in an internal organization** for your own team's work: contact the account team instead of using the Verification Portal.
2. **One user profile for a whole application:** ask before creating any user profiles.
3. **A customer's own bucket and key:** get the steps before the customer creates anything.
4. **The eligibility list:** download it with the API from a Claude Platform organization that's approved to offer EFS and has accepted the EFS terms, or have the account team send the file.